Every Monday, Darnell reshuffles which call-takers answer the hotel chain's reservations line. New hires join, one person moves to another department, and occasionally an existing assignment needs changing. He asks a developer to automate it.

In the Zoom Contact Center API, these people are queue agents, and four operations manage them. The Zoom plugin in anthropics/knowledge-work-plugins lists them like this:

```
GET    /contact_center/queues/{queueId}/agents           getQueueAgents
POST   /contact_center/queues/{queueId}/agents           assignQueueAgents
PATCH  /contact_center/queues/{queueId}/agents/{userId}  updateQueueAgent
DELETE /contact_center/queues/{queueId}/agents/{userId}  deleteQueueAgent
```

The shorter path works on the queue's agents as a group: GET lists them and POST assigns them. Adding `{userId}` targets one agent. The new hires go in through `assignQueueAgents`, the departing person is unassigned with `deleteQueueAgent`, and a change to one agent goes through `updateQueueAgent` with PATCH.